**Reading the two cache counters together**

`cache_creation_input_tokens` and `cache_read_input_tokens` are fields of the `usage` object in a Claude API response; the first counts tokens written to the prompt cache and the second counts tokens served from it. Viewed across many requests, they expose a misuse of automatic caching (top-level `cache_control`). If every request shows writes while the read count never spans the whole shared prefix, the automatic breakpoint is sitting after a unique per-request tail, and the write premium is being paid for content that is never read back.